Going from a bug report in an engineering channel to a draft pull request can start with a single reply to that report. The reply asks Claude to handle the bug, and Claude does the reproduction, identifies what causes the failure and proposes the change as a draft pull request. The product behind this is Claude Tag, and it requires that Claude has been added to the channel and that the team's repository is connected.